An operations engineer at a language school notices that the service pulling live Zoom audio drops after about a minute in every class. The logs show an unanswered message from Zoom shortly before each disconnect.

That pattern matches a missed heartbeat. According to the RTMS connection architecture reference in the partner-built Zoom plugin (anthropics/knowledge-work-plugins), both Zoom RTMS WebSockets, signaling for control and media for data, are kept alive by heartbeats. The server sends a Keep Alive Request (msg_type 12), and the client must respond immediately with a Keep Alive Response (msg_type 13):

```javascript
ws.send(JSON.stringify({
  msg_type: 13,
  timestamp: receivedMessage.timestamp
}));
```

Failing to respond closes the connection. The timeout is about 60 seconds without a heartbeat response on signaling and about 65 seconds on media. The handler has to be attached to both sockets.